**Can I guarantee a tool call and still get thinking on Claude Haiku 5.5?**

*My lookup agent sets `tool_choice` to `any` so that it always calls something. I'd also like it to think about which arguments to pass.*

Forcing the call rules out thinking beforehand. When `tool_choice` is `any` or names a specific tool, a Claude Haiku 5.5 response begins with the tool call and skips thinking. If you want the model to think first, switch to automatic selection:

```json
"tool_choice": { "type": "auto" }
```

Then describe in the prompt when the tool should be used, since the setting no longer forces it. Once thinking is possible, responses can include `thinking` blocks ahead of the call. Send those blocks back unmodified together with the tool results in your next request.